Every time a mobile developer wants to check a change, he sets up the simulator by hand and wires up the same test steps. His teammates each repeat that chore in their own way.

DoorDash dealt with this kind of work by standardizing skills across a team, which co-founder Andy Fang called really helpful in an "Office Hours with Boris Cherny" conversation. As Fang described it, a skill is something an engineer can call and let run in the background.

His example came from DoorDash's mobile development team. It put together skills that make it really easy to spin up the simulator and test particular workflows. According to Fang, these were tasks that would be "super manual and annoying" for an engineer to instrument personally. He also noted that standardized skills let everyone get the learnings of the most prolific people.